Requirements sometimes emerge only after you have tried a few ideas. While you are still comparing approaches or working out how a problem could be solved, each exchange with Claude teaches you something and lets you sharpen the next request. That conversational rhythm points to a local Claude Code session (terminal, IDE, or Claude Desktop) rather than a cloud session, which runs on cloud infrastructure and fits tasks that can be described exactly up front.